**Our gateway config still has a `desktop` setting that Claude Desktop dropped. I recall that this keeps the gateway from starting at all. Do I need to clean it up before restarting?**

That was the earlier behavior. Claude Code 2.1.341 (December 9, 2026) changed the Claude apps gateway so that, when a `desktop` setting is one that Claude Desktop has removed, the gateway starts with a warning instead of not starting. On 2.1.341 or newer, a leftover setting of that kind no longer blocks startup. If your gateway predates that release, the old refusal to start still applies.